**How does clinical-note-extract record whether a finding applies to the patient? Is it one status label per finding?**

It uses three labels. The clinical-note-extract skill, part of the healthcare plugin in Anthropic's GitHub repository anthropics/healthcare, captures a clinical finding's relationship to the patient on three independent assertion axes rather than one label. The axes are `presence` (whether the finding is there), `temporality` (its time frame) and `experiencer` (who has it). Each has a default: `present`, `current` and `patient`. The skill's assertion-classes reference says to set only the axes that the note moves off their default and to omit the rest. For "Denies chest pain.", only `presence` moves, to `absent`, so the other two axes are left out.